The cleanest way to get hold of a plan is to take it straight from the agent's own response. With the Claude Agent SDK for Python in plan mode (`permission_mode="plan"`), that means gathering every text block in `msg.content` as messages arrive from a `ClaudeSDKClient` named `agent`, then pulling out whatever sits between `<plan>` and `</plan>`. This method, message stream capture, is the preferred one.

```python
plan_content = []
async for msg in agent.receive_response():
    if hasattr(msg, "content"):
        for block in msg.content:
            if hasattr(block, "text"):
                plan_content.append(block.text)
```